Fetching the activities created from 07:00 up to 08:00 UTC on 20 April 2026 starts with the cURL call below, which sends the two time bounds and the page size as URL-encoded query parameters.

```bash
curl --fail-with-body -sS -G \
  "https://api.anthropic.com/v1/compliance/activities" \
  -H "x-api-key: $ANTHROPIC_COMPLIANCE_ACCESS_KEY" \
  -H "anthropic-version: 2026-10-21" \
  --data-urlencode "created_at.gte=2026-04-20T07:00:00Z" \
  --data-urlencode "created_at.lt=2026-04-20T08:00:00Z" \
  --data-urlencode "limit=5000"
```

A GET of this shape is a window-polling request against the Activity Feed, part of the Compliance API on Claude Platform.